A research assistant named Jonas has working Python code that sends photos to the Claude API. Now he has a short paper saved as `paper.pdf` and wants a summary of its findings, but the image block lists only picture formats.

PDFs have their own block: a document block, which has `type` set to `"document"`. When the PDF itself is sent as base64, a way of writing a file as text, the `source` also needs `media_type` set to `application/pdf`:

```python
import base64

with open("paper.pdf", "rb") as f:
    pdf_data = base64.standard_b64encode(f.read()).decode("utf-8")

content = [
    {
        "type": "document",
        "source": {
            "type": "base64",
            "media_type": "application/pdf",
            "data": pdf_data,
        },
    },
    {"type": "text", "text": "What are the key findings in this document?"},
]
```

The document block's `source` can instead hold a public URL or a file ID from the Files API.